CourtListener is the research tool that the README of Anthropic's `corporate-legal` plugin (claude-for-legal repository) names when it tells users to connect a research tool first, because the citation guardrails depend on one. If no research tool is connected, every citation carries the tag `[verify]`, and the reviewer note above each deliverable records that sources weren't verified. The skills work either way; a research tool simply shifts verification work off the user.